scvi-tools expects raw integer counts, so an AnnData object whose `adata.X` matrix holds normalized values causes trouble. According to the data preparation reference in the scvi-tools skill of Anthropic's Bio-Research plugin, the fix is to point setup at the raw counts by passing `layer="counts"`, a layer stored before any normalization. The error that this situation produces reads "X should contain integers".

```python
# Before any normalization
adata.layers["counts"] = adata.X.copy()

scvi.model.SCVI.setup_anndata(adata, layer="counts")
```